**`stop_reason` when a Resumable Messages response has no token**

`stop_reason` is the field to check when a Claude API response under the Resumable Messages beta has no `available` resumption token. A value such as `end_turn` means that the turn ends. With `max_tokens`, `server_timeout` or `pause_turn`, `stop_details.resumption` has a type other than `available`, such as `unavailable`. `model_context_window_exceeded` is a further value, handled as a response that has no token.